Clicking **Save** is not the last action when you put an AWS KMS key on a workspace in Claude Platform on AWS. The Claude Console next asks you to select a checkbox stating that you have read the CMEK (customer-managed encryption keys) documentation and to click **Confirm**, after which **Workspace settings updated.** appears. The result is irreversible. To get to that point with a key you've already added, select the workspace in the dropdown at the top of the Data retention page and choose the key under **Encryption key**.